To show a sidebar of what the candidate said, a Go interview-practice tool loops over the conversation it sends to Claude and keeps the human turns. It compared each message's role with a constant, and that constant is missing in v2 of the Claude Go SDK (the upgrade for API version `2026-10-21`).

The `MessageParamRole` and `BetaMessageParamRole` types were removed along with their constants. `MessageParam` is now a union, so the role is identified by which of `OfUser`, `OfAssistant`, or `OfSystem` is non-nil:

```go
// v1
if message.Role == anthropic.MessageParamRoleUser {
	blocks = message.Content
}

// v2
if message.OfUser != nil {
	blocks = message.OfUser.Content
}
```

When the sidebar only needs a text label, `message.GetRole()` returns a pointer to the role as a `string`. It returns `nil` if no field is set, so check the pointer before dereferencing it.